`anthropic-version` is required on Validate Plugin Marketplace Archive whenever a request leaves out the `anthropic-beta: ce-plugins-2026-09-01` header, which the endpoint accepts but does not demand. The curl example for `POST /v1/organizations/plugin_marketplaces/validate_archive` has no beta header and sends these two:

```bash
-H 'anthropic-version: 2026-10-21' \
-H "Authorization: Bearer $ANTHROPIC_API_KEY"
```

The bearer token is an Admin API key with the `read:plugins` or `write:plugins` scope. Claude Enterprise organizations alone have the Plugins API; Claude Platform (Claude Console) organizations and those with HIPAA readiness enabled do not.